**Q: New to Claude Managed Agents (beta). I saved a coordinator agent with a list of subagents. Do I pass that list again each time I open a session? I can't work out which argument takes it.**

No argument is needed. The roster, meaning the set of agents the coordinator may delegate to, is resolved from the coordinator's own saved configuration in its `multiagent` field. `sessions.create()` only has to point at the coordinator's ID. With the Python SDK, where `orchestrator` is the coordinator:

```python
session = client.beta.sessions.create(
    agent=orchestrator.id, environment_id=env.id, async_tools={"type": "enabled"},
    budget={"type": "limit", "max_list_cost": {"amount": "2500", "currency": "USD"}},
)
```

Nothing in that call names a subagent. The `budget` is there because sessions with dynamic workflows on should have one, and its amount is in cents, so "2500" is $25.